**Q: One of my skills won't load in Claude Code, and it's telling me to rename it. Another time it only said some names were refused, with a count. What's going on?**

The first message looks like this:

```
Not loaded: rename <path>, then restart — its name uses "<name>", a name reserved for the skills synced from your claude.ai account
```

Claude Code refused the item because its name uses one reserved for skills synced from your claude.ai account. Rename the item at `<path>`, then restart.

The second message is `N skill or command names refused: run with --debug to see which ([names]), rename, then restart`. Run Claude Code with `--debug` to see which names were refused, rename those skills or commands, and restart.